Dmitri is wiring an AI agent into Linear and hits a design question: when the agent finishes later, how does his server know where the answer belongs, if the server remembers nothing between requests?

The Managed Agents: Linear quickstart in Anthropic's claude-quickstarts repository answers by keeping that information on the session itself. It is a stateless webhook bridge on Linear's Agent Platform, and it works in two steps.

First, an `AgentSessionEvent` creates a Claude Managed Agents session, and the Linear session ID and organization ID are stored in the session metadata. Later, the `session.status_idled` webhook reads that metadata back and posts the reply as a comment. Because the IDs travel with the Managed Agents session, Dmitri's bridge recovers them when the second webhook arrives.